Letting Claude work with the files, calendars, emails, or messaging apps on a computer takes a one-click install in Claude Desktop. The user opens Settings > Desktop app, clicks "Manage" beside Extensions (the older layout uses Settings > Extensions), and picks from a curated directory of verified options such as iMessage or filesystem access. These packages are code signed, keep sensitive data like API keys in encrypted storage, and support enterprise policy controls. They are called desktop extensions, and technically they are local MCP servers for Claude Desktop.